A procurement manager at a media company has been asked to buy a deployment platform for apps that staff build with Claude. The company already has a commitment with Anthropic, and she wants to know if a new purchase has to sit outside it. For Netlify Enterprise, it does not. The product is available through the Claude Marketplace, and its listing states: "If you have an existing Anthropic commitment, you can apply it here." Her company's current commitment can therefore go toward Netlify Enterprise. The condition is that the organization already holds an Anthropic commitment. For the next step, the listing says to contact the team to find the right path for the organization.